The AWS region is a required setting for every Claude Platform on AWS client, and its environment variable is `AWS_REGION`. A constructor argument can supply it instead. This differs from `AnthropicBedrock`, the client for Amazon Bedrock, which falls back to `us-east-1`. The client for Claude Platform on AWS, the Anthropic-operated service, has no such fallback, so the region is always an explicit choice.

```python
from anthropic import AnthropicAWS

# Python: AWS_REGION must be set, along with ANTHROPIC_AWS_WORKSPACE_ID
client = AnthropicAWS()
```